The research group at a chemicals manufacturer asks Nadia, the gateway administrator, to give them back a built-in Claude Desktop tool that is restricted company-wide. She sets the tool to `allow` in the group's own policy, redeploys the Claude apps gateway, and finds that the restriction remains.

For most keys in a `desktop` block, a role policy's value overrides the `match: {}` catch-all base. Two keys work differently when they appear in both places, because the gateway keeps the base's restriction. With `disabledBuiltinTools`, the gateway uses the union of the base's list and the role policy's list, so a role can add disabled tools but cannot remove any. With `builtinToolPolicy`, a tool set to anything other than `allow` in the base keeps that value even when the role policy says `allow`. To free the tool for research, Nadia has to take the restriction out of the base.